`model` is the request parameter that tells Claude in Microsoft Foundry which deployment to call, and its value is the deployment name. A deployment is a model instance created inside a Foundry resource. Its name defaults to the model ID, such as `claude-opus-5-6` for Claude Opus 5.6. When you gave the deployment a custom name, that name replaces the model ID, as in this Python call:

```python
import os
from anthropic import AnthropicFoundry

client = AnthropicFoundry(
    api_key=os.environ.get("ANTHROPIC_FOUNDRY_API_KEY"),
    resource="example-resource",
)

message = client.messages.create(
    model="my-claude-deployment",
    max_tokens=1024,
    messages=[{"role": "user", "content": "Hello!"}],
)
```